At the start of an exchange that may need outside data, the application tells Claude how extra data can be obtained from external sources. It does this by sending those instructions along with the question itself, for instance a weather question accompanied by details on retrieving weather data. In Claude's tool use flow, this opening step is called the initial request.